**Q: A sampling dialog just popped up in the MCP Inspector TUI and I can't find an "Approve" button. What am I looking at?**

Submitting the form is the approval. For a sampling request (`sampling/createMessage`), the MCP Inspector TUI shows what the server sent, namely the messages, the system prompt and the token budget, above a response form with three fields: text, model and stop reason. Fill those in and submit, and the request is approved.

Form elicitation follows the same pattern. When a server asks the user for structured input, the TUI renders the requested schema using the same form it builds for a tool's arguments, multi-select fields included. Submitting that form accepts the elicitation.